When a company is your end customer, its user profile ID tells Anthropic which company a Claude API request belongs to but not which person there made it. If one identifiable person is behind a Messages request, you may add an identifier for them alongside the company's ID. It goes in the request's own `metadata` object rather than the user profile's `metadata` field, and the optional field is `metadata.user_id`.